A data analyst at a retail chain is building a dashboard of his company's Claude roles. His parser expects the reply to be a bare list of roles, so it crashes, and he also can't tell whether he has received everything.

The reply of List RBAC Roles (`GET /v1/organizations/rbac_roles`) is an object with three top-level fields. This beta Claude API endpoint lists role-based access control roles and serves Claude Enterprise organizations only.

- `data` is an array of `BetaRBACRole` objects, one per role.
- `has_more` is a boolean that indicates whether there are more results beyond this page.
- `next_page` is an opaque cursor string for the next page, or null.

His parser should read roles from `data` and check `has_more`. When that is true, it sends `next_page` unchanged as the `page` parameter of the next request. The parser must also accept null in `next_page`.